**Recovering an MCP server after your computer slept mid-connection**

When Claude Code reports that an MCP (Model Context Protocol) server connection timed out because the computer went to sleep or its clock changed, try the connection again and don't let the machine sleep before the attempt completes. If the server comes up this time, no further action is required. Should the same message return although the computer stayed awake and its clock was untouched, report it as an error. Inside an interactive session, the retry is done by running `/mcp`, picking the server, and selecting **Reconnect**.